**Q: I'm documenting the plugins our team has added to Claude. For Windsor.ai for CRM & Pipeline, I have the connector down as "Windsor Pipeline" pointing at mcp.windsor.ai. Is that right?**

That is correct on both counts. The connector included in the Windsor.ai for CRM & Pipeline plugin is named Windsor Pipeline, and it connects to `mcp.windsor.ai`. The connector's name differs from the plugin's name, so record them separately. The plugin as a whole connects a user's CRM, ad accounts and Google Analytics 4 to Claude through Windsor.ai, and it also ships with skills such as `crm-insights` and commands such as `/full-funnel`.